A design studio's only IT person, Tomasz, is writing proxy rules for twelve machines. Two developers installed Claude Code with Homebrew, and the rest used npm or the native installer. He is unsure whether `formulae.brew.sh` belongs in the rules for everyone.

Claude Code contacts `formulae.brew.sh` for one purpose: update version checks on Homebrew installs. An install made by any other method doesn't contact that host.

Tomasz therefore allowlists `formulae.brew.sh` for the two Homebrew machines, so that Claude Code can check there for a newer version. For the ten machines with npm or native installs he omits the entry, and they lose nothing by it. If the studio later drops Homebrew as an install method for Claude Code, Claude Code no longer needs the rule at all.